An unmet condition and an unshown condition get the same treatment in reviews of the Anthropic Terraform provider: the usual blocking finding, with the condition named. This applies to both allowed cases, an error moved from apply to plan and a break that comes with a state migration. One condition of the migration case, for example, is an upgrader from every earlier `Version`, not only the latest. The rule is stated in REVIEW.md of anthropics/terraform-provider-anthropic.